Whatever audience a tear sheet targets, the S&P Global plugin's tear-sheet skill needs three kinds of saved data. Company identifiers and market figures, including ticker, exchange, HQ, market_cap, enterprise_value, 52wk_high, 52wk_low, beta and ownership, go into the key-value file `/tmp/tear-sheet/company-profile.txt`. Reported line items by period go into `financials.csv`, with columns `period,line_item,value,source`. Derived metrics, written during Step 3b (Calculate Derived Metrics), go into `calculations.csv`, with columns `metric,value,formula,components`. These are the only three intermediate files marked as used by all four audience types: equity research, investment banking/M&A, corporate development and sales/business development.